**Changing keyboard shortcuts in the Claude Code CLI**

To assign different keys in Claude Code's interactive command-line interface, first look at which shortcuts are reserved, then run `/keybindings` during a session. The command opens the bindings file or creates it. Edits are hot-reloaded, meaning the session you're in picks them up. The file being edited is `~/.claude/keybindings.json` in your home directory.